The `/model` command in Claude Code switches the model and saves your choice as the default for new sessions by writing the `model` field in your user settings. In the picker, `Enter` switches and saves the default, while `s` switches for this session only and leaves the default unchanged. Typing `/model <name>` directly behaves like `Enter`:

```text
/model sonnet
```

To use a key other than `s`, rebind `modelPicker:thisSessionOnly`.